**Q: I just want to check that MCP works in Claude Code without creating accounts or hunting for tokens. What's an easy server to try first?**

Use the Claude Code documentation MCP server. It's hosted at `https://code.claude.com/docs/mcp` and provides full-text search over the Claude Code docs. No authentication is required and there's no special configuration, which makes it a good way to test the Model Context Protocol (MCP) setup flow before you move on to servers that need a sign-in.

Register it from your terminal and check its status:

```bash
claude mcp add --transport http claude-code-docs https://code.claude.com/docs/mcp
claude mcp list
```

You should see `✔ Connected` next to `claude-code-docs`, which means it's ready to use in a session.